# How to check a developer's setup when gateway spend events carry no group

The Claude apps gateway can tag each `spend.metered` audit event with a `billing_group`, so that admins can total cost per team. Use these steps when a developer's events have no `billing_group` and also no `billing_group_ignored` field, the flag that marks a group the identity provider didn't send.

1. **Confirm that `attributionProject` is set.** This Claude Code setting names the group, and it can live at any settings level. A repository settings file looks like this:

   ```json .claude/settings.json
   {
     "attributionProject": "payments"
   }
   ```

2. **Confirm the version.** The developer's machine must run Claude Code v2.1.327 or later. Each gateway replica needs v2.1.327 or later as well.

3. **Confirm that the developer trusts the repository's folder.** A repository settings file like the one above applies only once the folder is trusted.

4. **Check when they signed in.** An admin turns on group logging by setting `billing_group_tag` in the `admin:` block of `gateway.yaml` and redeploying. A developer whose sign-in predates that change should run `/login` in Claude Code. Without that, the change arrives when the sign-in renews, which takes up to `session.ttl_hours`.

5. **Ask whether they work in Claude Desktop's Code tab.** If so, check the conditions for applying a gateway policy's `code` settings in the Code tab. Including the tab in a group's total means meeting those conditions first and then placing a setting, such as `attributionProject`, under a gateway policy's `code` key. In the same edit, rename every `cli` block to `code` so that the gateway can start. Spend from Cowork, Chat, and other Code tab sessions can be missing from the total.